A startup founder has a demo in which Claude turns customers' notes into event plans. It impressed investors, and now it has to serve wedding planners, school fundraisers and conference organizers, who all write differently. She is deciding whether to spend scarce engineering time on testing the prompt.

This is the situation in which prompt evaluation earns its cost. Prompt evaluation is automated testing that gives objective metrics on a prompt's effectiveness. It requires more upfront investment in time and resources than manual checks, and that investment pays off when an application needs reliable, production-ready Claude prompts that work consistently across diverse user inputs.

Before launch, her team runs the planning prompt through an evaluation pipeline with notes from each kind of customer, reads the scores and revises the prompt based on them.